**Passing the key and version when validating a marketplace archive**

Authenticating a plugin marketplace archive check on the Claude API takes an Admin API key holding the `read:plugins` or `write:plugins` scope, from a Claude Enterprise organization without HIPAA readiness enabled. The example curl request reads the key from `$ANTHROPIC_API_KEY` and states the version `2026-10-21`:

```bash
-H "Authorization: Bearer $ANTHROPIC_API_KEY" \
-H 'anthropic-version: 2026-10-21'
```

Those are the `Authorization` and `anthropic-version` headers for Validate Plugin Marketplace Archive (`POST /v1/organizations/plugin_marketplaces/validate_archive`). A request that omits `anthropic-beta: ce-plugins-2026-09-01`, which is accepted but not required, has to include `anthropic-version`.